Attaching Agent Skills to a Claude API call from C# takes two pieces and no beta client. One piece is a code execution tool, and for this feature the Anthropic C# SDK class is `CodeExecutionTool20260521`. The other piece is a container description that lists the skills. It is written as a `ContainerParams` object whose `Skills` property holds `SkillParams` entries, and the request goes to the non-beta `client.Messages.*` endpoint.

```csharp
new ContainerParams { Skills = [new SkillParams { ... }] }
```